Say the list permissions are in order and your self-hosted Claude Managed Agents server reads Amazon Bedrock's model list, but saving an agent with a newer model still returns `model is not supported`. Bedrock may have the model under a different ID, which you resolve by mapping the model ID. One way this happens is that none of the model's inference profiles has an ID beginning with your configured `model_id_prefix`.